Two private keys in a Claude Enterprise MCP tunnel remain in your hands: the key of your proxy's server certificate and the key of the certificate authority (CA). Anthropic works with the certificates. It checks the server certificate against those the tunnel lists, ignores ones that have expired or been revoked, and doesn't connect when the tunnel has none. The certificates it checks against are the tunnel's CA certificates.